Effort is a Claude API parameter that sets how much a model thinks, calls tools, and verifies its own work. Its default on the Messages API is not the same across models: Claude Opus 5.5 defaults to `medium`, while Claude Sonnet 5.5 and Claude Fable 5.2 default to `high`. Turning effort down usually reduces cost per task and often shortens the run. The accuracy lost in exchange has no fixed size, since it depends on both the task and the model.